**Q: Somewhere in a meeting recording we talked about pricing and I really don't want to scrub through the whole thing. Am I right that the VideoDB plugin can locate that spot?**

You're right. The `video-search` skill in the VideoDB plugin for Claude finds a moment in a video or answers a question about it. It searches inside a video, a library or a meeting recording, and "find where they talk about pricing" is one of the example requests in its marketplace description. The matching command is `/find`, with this usage:

```
/videodb:find <YouTube link, URL or m- id> <what to look for, or a question>
```

The first argument identifies the video. The second is either a description of what to look for or a question about the video.